The stakeholder-update skill in Anthropic's product-management plugin lists four tips for running sprint planning. The facilitator should come with a proposed priority order and not ask the team to prioritize from scratch. Overcommitment deserves pushback, because "It is better to commit to less and deliver reliably." Every item needs a clear owner and clear acceptance criteria. Items that are underscoped or have hidden complexity should be flagged.